**Q: Why might the page an agent sees in Zoom Cobrowse look different from the customer's, with softer photos, another layout, or missing fonts?**

Each of those symptoms matches a known rendering limit of the Zoom Cobrowse SDK, as listed in the `zoom-cobrowse-sdk` skill of the partner-built Zoom plugin for Claude. High-resolution images may be compressed, which can account for softer photos. Different screen sizes may cause CSS media query differences, so a responsive layout can differ between the two views. Cross-origin fonts, meaning fonts served from another origin, may not render because of CORS restrictions, the browser's cross-origin resource sharing rules. Cross-origin images may not render either, for the same CORS reason.